A lasting reference to an RBAC (role-based access control) Role read through the Anthropic Terraform provider should be the role's `id`, not its name. The reason is that a built-in role carries Anthropic's name for the access it grants, and Anthropic may change that name. In the `anthropic_rbac_roles` data source, the attribute holding this changeable name is `display_name`.

```hcl
data "anthropic_rbac_roles" "roles" {}

output "lasting_references" {
  value = [for role in data.anthropic_rbac_roles.roles.items : role.id]
}
```